# How to do a first check on a missing status line in Claude Desktop on 3P

In Claude Desktop on third-party (3P), the status line is one line of your organization's text above the message box in the Claude and Code tabs. It comes from a program that you install and name in the `sessionStatusLine` key, and it needs Claude Desktop 4.4212.0 or later. When the program fails, the line disappears without showing the user an error, so the investigation starts in the log.

1. **Open the log.** On the user's device, find `main.log` in the logs directory and search it for `sessionStatusLine`. Expect messages about the key and the program run. Whatever the program printed isn't recorded in these entries.
2. **Check whether the key was accepted.** `Failed to parse managed config` or `was not applied` tells you that Claude Desktop rejected the entire key. A `Failed to parse` entry also states what is wrong.
3. **Check whether the program was allowed to start.** `was not run` comes with a cause, for example a folder that users can write to, or a Windows path outside `Program Files`. Fix the cause that the entry names.
4. **Interpret an empty search.** Finding no entry leaves two explanations. The program may have printed nothing, which Claude Desktop doesn't log, or the key may not have reached the app. Restart Claude Desktop and check which configuration source applies on that device.
5. **Restart after every change.** Claude Desktop doesn't write an entry for each failure of the same kind, so a quiet log after an edit doesn't prove that the edit worked. Restart the app after each fix, then search again.